**Does the agent have to poll its scripts?**

*My mental model is that after launching scripts, the agent loops and checks on them. This is Claude Managed Agents with async tools.*

No loop is needed. With async tools (beta, header `managed-agents-2026-04-01`), the agent waits after each response that only starts scripts, and also after a response that uses no tool. The wait ends when a script gives output, when a script ends, or when a message arrives. It can also end when a call becomes an MCP Task.

Two situations skip the wait. If a script fails to start, or if a response that starts scripts is cut off, the agent continues immediately.